Priya has just joined a team that builds agents on the Claude API. Her lead asks her which vaults already exist, and the only record is a spreadsheet that someone stopped updating months ago. She would prefer to ask the API directly.

The List Vaults endpoint of the Claude API answers this question. It is a beta endpoint, called with `GET /v1/vaults`, and it returns the vaults as `BetaManagedAgentsVault` objects. The list is paginated, which means that one response holds one page of vaults and a token for the next page.

```bash
curl https://api.anthropic.com/v1/vaults \
    -H 'anthropic-version: 2026-10-21' \
    -H 'anthropic-beta: managed-agents-2026-04-01' \
    -H "Authorization: Bearer $ANTHROPIC_API_KEY"
```

Priya can replace the spreadsheet with a script that makes this call and follows the pages until none remain.